A product manager at a sales-training company has two worries before her team switches their Zoom app from its older permissions to the newer ones: whether the change has to go through review, and what happens to customers who are already connected. The zoom-oauth skill of the Zoom plugin addresses both for a move from classic scopes (legacy) to granular scopes (fine-grained). No review is needed if the app is only migrating or reducing scopes; the skill grants that exemption for those two cases alone. Tokens held by existing users continue with their classic scope values until those users re-authorize. New users get granular scopes after the migration. Her team should therefore expect both kinds of scope values among customers until existing ones authorize again.